**Q: Can I get Claude Code to tell me what it intends to do before it touches anything in my repo?**

Use plan mode. It is a read-only mode in which Claude explores, explains and proposes, but does not edit files or run commands. Its purpose is to let you review an approach before you let Claude execute it.

There are two ways in. Shift+Tab toggles it, since that shortcut cycles through Claude Code's permission modes. The `/plan` command enters it directly and optionally takes a task description:

```
/plan split the billing module into smaller files
```

Claude then proposes an approach for that task without changing your code, and you can switch out of plan mode with Shift+Tab once you are satisfied with it.